**Q: One of my Reply.io sequences has stopped sending and I can't tell why. Would the Claude plugin help, or does it only start and stop things?**

Reply.io MCP for Claude does more than switch sequences on and off. Its listing in the Claude marketplace says you can figure out why a sequence isn't sending, so that diagnosis is something you can ask Claude for directly. The plugin also lets you start, pause and archive sequences. For reporting, you can pull a sequence's stats and compare performance across several sequences, so the same conversation can cover both the stalled sequence and how your other ones are doing.